**Handover note: our Voyage AI embedding job**

You are taking over the job that turns product text into embeddings, the numeric vectors behind our search. The provider is Voyage AI by MongoDB, since Anthropic offers no embedding model.

*How the job calls the model.* It sends HTTP requests to the Atlas Embedding and Reranking API, with our MongoDB Atlas model API key as a bearer token. This command reproduces a call by hand:

```bash
curl https://ai.mongodb.com/v1/embeddings \
  -H "Content-Type: application/json" \
  -H "Authorization: Bearer $VOYAGE_API_KEY" \
  -d '{"input": ["Sample text 1", "Sample text 2"], "model": "voyage-4", "input_type": "document"}'
```

*What the parser expects.* The reply is JSON with `"object": "list"` at the top, alongside `data`, `model` and `usage`. Every item in `data` has `"object": "embedding"`, an `embedding` array of floats and an `index`. We use `index` to pair vectors with inputs: 0 belongs to the first text and 1 to the second. We log `usage.total_tokens` from each reply.

*If you want a client library.* Two official ones exist besides plain HTTP, and each has a condition for Atlas keys. The `voyageai` Python package has to be at version 0.3.7 or later. The TypeScript client needs `https://ai.mongodb.com/v1` as its `environment` option.

*Still open.* The catalog team's application uses an API key from the Voyage AI platform, which is a different thing from an Atlas model API key. They asked to share our job. Send them to MongoDB's guide "Migrate your applications to use the Atlas Embedding and Reranking API", which addresses keys of that kind.